Backslash paths, the Windows style of writing file locations, should be kept out of Agent Skills on Claude Platform because they cause errors on Unix systems. Unix-style paths with forward slashes work across all platforms.

- Good: `scripts/helper.py`, `reference/guide.md`
- Avoid: `scripts\helper.py`, `reference\guide.md`

The rule has no exception for the author's operating system: forward slashes should always be used, even on Windows.